Keep-alive requests on Claude Opus 5.5, sent with `max_tokens: 1` to refresh the 5-minute prompt cache, beat the 1-hour cache setting when pauses were occasional. In Anthropic's triage measurement they cost 8% to 18% less with 5% and 10% of turns paused. A pause before every turn reversed the result:

| Pause before every turn | Keep-alive cost versus 1-hour |
| --- | --- |
| 6 minutes | 4% to 6% more |
| 20 minutes | 9% to 10% more |
| 45 minutes | 56% to 58% more |

These figures cover `medium` and `high` effort.